**Q: Suppose a Claude Managed Agents subagent is waiting on me for three tool calls and I interrupt it instead of answering. Will the model run again to wrap things up?**

No, the model is not sampled in that case. A subagent thread waiting on your client is blocked on `requires_action`. When a `user.interrupt` reaches it, the platform does two things directly:

1. It closes every pending tool call, all three in your example, with an error tool result reading "Tool execution was interrupted before completion. Please retry."
2. It emits `session.thread_status_idle` once more, this time carrying `stop_reason: end_turn`.

So that `end_turn` comes from the interrupt, not from a fresh model response. Threads of a workflow run are different: don't rely on an interrupt to close their pending calls. Managed Agents is a beta feature.